**Q: I assumed every Claude model has an off switch for thinking. How do I flip it on Claude Mythos Preview? I just want quick answers.**

Claude Mythos Preview has no such switch, because it always thinks. Some models do let you turn thinking off through the Claude API. Claude Opus 5 and Claude Haiku 5.5, for example, accept `{"type": "disabled"}` as the `thinking` value at `high` effort or lower. Send that value to Claude Mythos Preview and you get a 400 `invalid_request_error`.

What you can do is reduce how much it thinks. Leave the `thinking` parameter out of the request, which gives adaptive thinking by default on this model, and lower the effort level in `output_config.effort`:

```json
{
  "output_config": {"effort": "low"}
}
```